**SAP Fiori MCP Server**

The SAP Fiori MCP Server is a connector listed in the Claude marketplace on claude.com. According to its listing, it is used to "Generate and adapt SAP Fiori elements applications with AI coding assistants." The description names two kinds of work, generating SAP Fiori elements applications and adapting them, and both are done through an AI coding assistant. The listing sits at claude.com/marketplace/plugins/sap-fiori-mcp-server-connector and carries an "Add to Claude" link that opens in a new tab.